Tomás, a graduate student, bought his Claude subscription in the Claude for iOS app and wants to ask for his money back. Since Apple processed that App Store payment, the request goes to Apple:

1. Sign in at reportaproblem.apple.com with the Apple Account used to purchase the subscription.
2. Tap or click "I'd like to," then choose "Request a refund."
3. Choose the reason for the request and click "Next."
4. Select the Claude subscription and click "Submit."

Apple reviews the request and notifies him of its decision, which is at Apple's discretion. If he wants to know where things stand, he can return to reportaproblem.apple.com at any time to check the status. Submitting the request doesn't cancel the subscription, so he must cancel separately to avoid future charges.